**Balancing intelligence and speed among the Claude 3 models**

Sales forecasting and targeted marketing are examples of high-throughput work. For tasks of that kind, one Claude 3 model was singled out as striking the best balance between intelligence and speed. A reference answer in the evaluation set of the Claude Cookbook's RAG (retrieval augmented generation) guide, published on July 2, 2024, and concerned with the Claude 3 generation, identified that model as Claude 3 Sonnet.